Counting only the lead agent understates who can touch your files. Once a task is split into subtasks, a set of subagents starts in parallel, and the shell commands each one writes run on your own computer with nothing isolating them. The risk of unsandboxed execution is spread across all of these agents at the same time. This parallel dispatch is the fan-out of the orchestration mode example, a Python script for the Claude API whose bash tool runs locally without a sandbox.